**Q: Is there a tool that finds a cheaper Claude setup by testing rather than guessing? And does it start billing the moment I launch it?**

Yes to the first, no to the second. The Claude API skill has a `hillclimb` command that searches for a cheaper or more accurate configuration by measurement. It tries candidate changes, such as a different effort level, a different model, or an edited prompt, and scores them against an evaluation set. Nothing is spent up front. The command begins by asking you four questions, then presents its plan and waits. Evaluation runs start only after you approve that plan, so you can read what it intends to do before any money goes out.